Mei supports a retail chain's office staff. The brand package that her team published last week is missing from a colleague's Settings page, and so far her troubleshooting has consisted of reinstalling the app and guessing.

The package is a design system plugin for Claude Desktop on third-party (3P): brand templates shared with an organization through a plugin marketplace. When one doesn't appear, the app's log is the place to look. Mei opens `main.log` in the app's logs folder and searches for the plugin's name along with one of three words:

- `unpinned`: set `ref` to the full commit (Git marketplace) or set `manifestSha256` (web server).
- `external`: move the plugin into the marketplace's own repository.
- `unverified`: add the `sha256` of the plugin's archive in marketplace.json.

Finding no line for the plugin points her instead to spelling, repository access and the feature switches.